A principal investigator wants his lab to take an AI course together and needs an outline to divide across group meetings. AI Fluency for Scientists, a beta course on Claude Academy, comes in six sections that he can schedule in order:

1. Lay the groundwork
2. Give AI the context and goals it needs
3. Build good habits for working with AI
4. Learn to work agentically
5. Find the edge of Claude's evolving capabilities
6. Set benchmarks for the progress that matters to you

Each section states what learners will have at its end. The third, for instance, yields seven habits that get better results from any AI tool. The six sections together hold 40 lessons and take about 3 hours.